**A misread whiteboard photo**

Picture a whiteboard diagram that Claude Haiku 4.5 has summarized incorrectly. The first thing to examine is the photo: is it sharp, of good quality, and the right way up? Once the image passes, the next move is to rework the request with prompt engineering techniques. An error that survives both attempts should be reported, either by flagging the output with thumbs up/down in claude.ai or by reaching Anthropic's support team.